# Troubleshooting: no reasoning appears in a Claude Sonnet 5.5 response

**Applies to:** extended thinking on Claude Sonnet 5.5 (`claude-sonnet-5-5`) through the Anthropic Python SDK. Extended thinking returns Claude's reasoning in `thinking` content blocks ahead of the final answer.

## First check

Print the type of every block in the response. A `"thinking"` block holds its text in `block.thinking` and a signature in `block.signature`, a `"redacted_thinking"` block holds `block.data`, and a `"text"` block holds the answer in `block.text`.

```python
for block in response.content:
    if block.type == "thinking":
        print("thinking", len(block.thinking), bool(block.signature))
    elif block.type == "redacted_thinking":
        print("redacted", len(block.data))
    elif block.type == "text":
        print("text", block.text)
```

## Symptom: a thinking block exists, but its text is empty

**Cause.** The request did not set `display`, and Claude Sonnet 5.5 defaults it to `"omitted"`. The signature is present and the thinking tokens are billed, but no text is returned.

**Fix.** Ask for a summary of the thinking:

```python
thinking={"type": "adaptive", "display": "summarized"}
```

## Symptom: there is no thinking block at all

**Cause.** Thinking on Claude Sonnet 5.5 is adaptive, meaning that the model sets the amount for each request, and it may conclude that a prompt needs none. This happens most often with easy prompts and lower effort, where effort is the `output_config` setting for how hard the model thinks.

**Fix.** Write parsing code that tolerates a response without a thinking block. When you need to see thinking reliably, for instance in a demonstration, do what the Claude Cookbook extended thinking notebook does: send a small constraint-satisfaction puzzle and set `output_config={"effort": "xhigh"}`.